The builder of a survey analysis tool planned a "Launch batch" button wired to its own endpoint, plus a permission rule to approve each launch. Neither piece has anything to attach to.

In Claude Managed Agents (beta, header `managed-agents-2026-04-01`), a workflow run is the background execution of a program the agent writes to run many agents. No additional API call starts one. The app describes the work in a `user.message`, and the agent determines from it whether and when to begin a run. The developer steers that decision with wording, in the message or the system prompt, such as "When given more than a few survey files, start a workflow run." The button can simply send such a message.

Permission policies cover the tools that a run's agents call, not the act of starting the run. Dynamic workflows need the `multiagent_20261001` type, which Amazon Bedrock lacks.